**Q: What does `recalc.py` actually do to a DCF workbook?**

`recalc.py` is a script from the `xlsx` skill, and the dcf-model skill in Anthropic's anthropics/financial-services repository uses it on the discounted cash flow (DCF) workbooks it generates. It first recalculates all formulas in all sheets using LibreOffice. It then scans every cell for seven Excel errors: #REF!, #DIV/0!, #VALUE!, #NAME?, #NULL!, #NUM! and #N/A. The result comes back as detailed JSON giving error locations and counts, which Claude uses to fix the workbook before delivering it.